# Which Delete Request Fits Your Platform: Telemetry Destinations

A telemetry destination receives spans from the Claude API. Deleting one uses the `DELETE` method and a URL ending in `/v1/organizations/telemetry_destinations/{destination_id}` on each of the three platforms below. The host, the URL prefix and the credentials differ.

**Calling the Claude API directly:** use `api.anthropic.com` and pass the API key as a Bearer token.

```bash
curl https://api.anthropic.com/v1/organizations/telemetry_destinations/$DESTINATION_ID \
    -X DELETE \
    -H 'anthropic-version: 2026-10-21' \
    -H "Authorization: Bearer $ANTHROPIC_API_KEY"
```

**Working on Claude Platform on AWS:** the host contains the AWS region, the request is signed with SigV4 (AWS request signing), and two more headers carry the session token and the workspace ID.

```bash
curl https://aws-external-anthropic.$AWS_REGION.api.aws/v1/organizations/telemetry_destinations/$DESTINATION_ID \
    -X DELETE \
    -H 'anthropic-version: 2026-10-21' \
    --aws-sigv4 "aws:amz:$AWS_REGION:aws-external-anthropic" \
    --user "$AWS_ACCESS_KEY_ID:$AWS_SECRET_ACCESS_KEY" \
    -H "x-amz-security-token: $AWS_SESSION_TOKEN" \
    -H "anthropic-workspace-id: $ANTHROPIC_AWS_WORKSPACE_ID"
```

**Working on Google Cloud (Anthropic managed):** the URL names the Google Cloud project, and the Bearer token is an access token printed by gcloud.

```bash
curl https://claude.googleapis.com/v1/projects/$ANTHROPIC_GOOGLE_CLOUD_PROJECT/locations/global/claudeOrganization/invoke/v1/organizations/telemetry_destinations/$DESTINATION_ID \
    -X DELETE \
    -H 'anthropic-version: 2026-10-21' \
    -H "Authorization: Bearer $(gcloud auth application-default print-access-token)"
```

All three commands send `anthropic-version: 2026-10-21`. The endpoint treats that header as an optional string.